Whether context should be on hand throughout a set of chats or should apply at the moment a particular task comes up determines which feature of the Claude apps to use. Knowledge that every chat in one workspace can draw on is the behavior of a project, whose files are available in all of its conversations. Instructions that take effect upon invocation are the behavior of a Skill, which Claude loads dynamically when a request makes it relevant.